**I'd guess the issuer for Claude federation is just our Secrets Manager hostname, like `https://acme.secretsmgr.cyberark.cloud`. Correct?**

The hostname alone is too short. For Idira Secure Workload Access (SWA), the issuer URL belongs to the trust domain. Take the trust domain's `jwt.discovery_endpoints.oidc_discovery_url` value and delete `/.well-known/openid-configuration` from the end. What remains still includes the trust domain path. With tenant subdomain `acme` and trust domain `prod.example.com`, the Workload Identity Federation issuer on Claude Platform takes that URL as `issuer_url` and uses `discovery` mode for keys:

```json
{
  "name": "swa-prod",
  "issuer_url": "https://acme.secretsmgr.cyberark.cloud/api/swa/trust-domains/prod.example.com",
  "jwks": { "type": "discovery" }
}
```